Claude for Word works with the user directly in their document. The collaboration with Claude happens in the Word document that the person is working on. As an example of this way of working, Claude Academy's video tutorial on Claude for Word shows a rough draft being developed into a polished, finished document without the writer leaving Word.